# Red pen: correcting a draft change plan for the Anthropic Terraform provider

A new engineer drafted four changes. Each draft line is followed by its correction.

> *Claude API: add `anthropic_external_key` and `external_key_id` together, then apply.*

Split it. After Anthropic has been granted access to the encryption key, apply `anthropic_external_key` alone and validate the key. Only then set `external_key_id` on the `anthropic_workspace`. The workspace can never detach or replace that key.

> *Claude Platform on AWS and Google Cloud: set `external_key_id` for both.*

That is right for Claude Platform on AWS, where you declare `anthropic_external_key`, set `external_key_id` on an `anthropic_workspace`, and attaching checks the key. It is wrong for a provider block on Claude Models on Google Cloud (Anthropic managed). There you apply `anthropic_external_key`, and then verify and attach the key in the Claude Console. The attachment is permanent on both.

> *Swap agents: delete the old agent's block and add the new one.*

Leave the old block in for now, because destroying an agent permanently archives its deployments. The first apply adds the new agent, changes each deployment's `agent` argument (and `version`, where it's set), and turns off the old agent's deletion protection. Remove the old block in a second apply, after the first succeeds.

> *Rename the service account: edit the name.*

A new name replaces the account, and a federation rule targets this one. Use this order:

1. Add `lifecycle { create_before_destroy = true }`.
2. Apply `deletion_protection = false` on its own.
3. Apply the new name.
4. Apply `deletion_protection = true`.

Step 1 makes Terraform create the new account and update the rule before it archives the old account.